Who does the authorization server see when a self-hosted Claude Managed Agents server asks it for an agent's access token? It sees the agent rather than a user, because the server presents a short-lived JSON Web Token (JWT), signed by the server itself, that identifies the agent. The authorization server in front of the MCP server is where that JWT is traded for the token. The JWT is a workload authorization grant, and grants are in beta.